Reader comments under a magazine's articles come from a third-party widget embedded from another domain. A moderation helper on `claude-sonnet-5` reads the page, gets the article's links, and finds nothing for the widget's buttons.

In the browser use tool (`browser_toolset_20260801`), references depend on the accessibility tree, the page's structured description of its elements. Elements inside cross-origin iframes often have no useful node there. The same is often true of heavily virtualized lists, canvas-rendered interfaces, and embedded video or remote-desktop surfaces.

For such content, Claude Sonnet 5 looks with `screenshot` and `zoom`, then clicks by coordinate:

```json
{ "target": { "type": "coordinate", "x": 910, "y": 744 } }
```

The values are viewport pixels. Working out that this point falls inside the comment iframe and not the outer page is left to the executor, the application's own browser automation, which must resolve the frame.